Tomás, a freelance bookkeeper, was lent a Windows laptop by a client, and his account on it has no administrator rights. He wants Claude on the machine with everything working, and he wonders whether he has to ask the client's IT person for help.

That depends on whether he needs Claude Cowork. An individual installation of Claude Desktop for Windows with full feature support, Cowork included, requires administrator privileges. During the install, Windows shows a UAC prompt, the dialog that asks for administrator approval.

Without admin access, Tomás can still install Claude, but Cowork on desktop will not be available. To get the full feature set, he downloads the user-friendly installer from Claude's download page and has someone with administrator privileges approve the UAC prompt when it appears.